**I've been assuming a remote session transcript from the Claude Compliance API is a full record of everything Claude saw, and that each "user" turn is something a human typed. Is that right?**

Neither assumption holds. The transcript that Claude Enterprise organizations get from `/v1/compliance/apps/sessions/remote/{session_id}/messages` covers user prompts, assistant responses, and tool calls and results, but thinking blocks and images are left out. It also doesn't contain every message that Claude received during the session.

The `user` role doesn't guarantee a human author, either. In Claude Tag, for example, posts that an app makes through a person's Slack account can show up as `user` messages. Treat the role as a position in the conversation, and avoid labeling all such messages as human-written in your export.